# Decision guide: updating, archiving or removing with the Claude API's Federation endpoints

When a federation issuer or federation rule in the Claude API's beta organization endpoints needs to be changed or retired, the right request depends on the object and the goal. Every request below requires an OAuth access token with the `org:admin` scope. Admin API keys are not accepted.

**Do you want to inspect or change one federation rule?** Use the rule's own path. GET retrieves the rule, and POST on the identical path updates it.

```
GET  /v1/organizations/federation_rules/{federation_rule_id}
POST /v1/organizations/federation_rules/{federation_rule_id}
```

**Do you want to archive the rule?** Append `/archive` to the rule's path and send a POST.

```
POST /v1/organizations/federation_rules/{federation_rule_id}/archive
```

**Is the object to archive a federation issuer?** The shape is the same, built on the issuer's path and its `federation_issuer_id`.

```
POST /v1/organizations/federation_issuers/{federation_issuer_id}/archive
```

**Do you want to take a single workspace off a rule?** This case uses a different method. Send DELETE to a path that carries both the rule ID and the workspace ID.

```
DELETE /v1/organizations/federation_rules/{federation_rule_id}/workspaces/{workspace_id}
```

The choice of method follows from these cases. Issuers and rules are archived by POST to an `/archive` path, and neither has a DELETE endpoint in the Federation group. DELETE is used by exactly one Federation endpoint, the one that removes a workspace from a federation rule. For a POST aimed at a specific rule, updating and archiving are told apart by the `/archive` suffix.